Commenter is the default role on a shared artifact in Claude, such as a tracker built from a chat. When the user adds teammates to the artifact, each one starts as a commenter. A teammate who needs to enter information or check off tasks, without changing the tracker itself, can be made a contributor instead. Sharing options depend on the user's plan.